The `denyRead` glob expansion in Anthropic Sandbox Runtime (srt) descends symlinked directories on Linux and places every mount where the path really is; bubblewrap 0.12 and later refuse to mount on a symlink. An entry reached through a symlink is therefore denied under every name leading to it. A link that leads back up the tree is not descended and denies what it reaches only when it is itself a match. A link resolving to nothing is skipped. `allowRead` globs are not expanded through symlinks; they match the link itself.